A host app that located context usage rows by their display names got a better key in version 0.3.352 of the Claude Agent SDK for TypeScript: the `id` added to every category in `/context`'s structured usage. The release also relabeled subscription logins with an unknown plan. Such a login used to show as "Claude API" and now shows as "Claude subscription", in the account info field `subscriptionType`.